**Thinking blocks vanished midway through a response, and the output token limit seemed to go faster than the visible text explains. We use strict tools. Related?**

It can be. On the Claude API, a strict tool call (`strict: true`) that doesn't match its schema, or that names a client tool not in the request, can change how thinking behaves for the rest of that request.

There are two possible effects. Thinking that the response doesn't return can still count toward your output token limit, and the response might include no more thinking blocks.

On models later than Claude 5.5, a mismatch can pass without an error, leaving only fewer tool calls than you expected, so check the call count as well. If the response stopped with `schema_enforcement_failed`, discard it and don't run its calls.